A consultant's tool pulls the biggest risk from client status reports, and it keeps flagging harmless remarks as threats when a report raises no risk at all. She blames the model and has not reread her prompt.

The `explanation` returned by an LLM judge, the second model that grades answers in an eval, can name the kind of mistake, and that mistake may trace back to the prompt. In the Claude Academy demo recorded in August 2026, report r045 said of a county permit renewal that "the team does not anticipate any issues with the renewal." Claude Haiku 4.5 returned the renewal as the top risk. The judge explained that the answer converted a reassuring routine note into a top risk and that `null` was correct. The extraction prompt never said what to do when a report names no risk, and she should check hers for that gap.